**Which group-by fills which field**

`claude_project_id` and `tags` follow one rule in the Usage and Cost Analytics API's beta project reporting: each is `null` on every row until the request groups by its dimension.

| Field | Filled when grouping by | SDK names |
| --- | --- | --- |
| `claude_project_id` | `claude_project_id` | Java `claudeProjectId`, PHP `claudeProjectID`, C# and Go `ClaudeProjectID` |
| `tags` | a tag | C# and Go `Tags` |

A request grouped by project alone therefore shows no tag values.